**Q: I build a product on Claude. What did the GitHub session at Code with Claude cover, and was it meant for teams other than GitHub?**

The Code with Claude session with GitHub CPO Mario Rodriguez and Anthropic's Brad Abrams covered techniques that range from caching and evaluation to what Anthropic's session page calls "the new Advisor strategy". These were discussed as ways that GitHub's Copilot team raises quality and lowers costs at scale.

It was aimed at other builders too. Anthropic presented the session as a source of reusable practice, telling its audience: "Walk away with patterns you can apply to your own Claude-powered product." A developer with a Claude-powered product is therefore the intended listener, while GitHub Copilot supplies the example.